**Does the tunnel sign in to my MCP server for me?**

I assumed the Claude Enterprise MCP tunnel presents some credential of its own to the backend, the way certain gateways do.

**Answer:** It presents none: an MCP tunnel doesn't authenticate to your MCP servers. Authentication is each server's job, so require OAuth on every MCP server, following the MCP authorization specification at https://modelcontextprotocol.io/specification/2025-11-25/basic/authorization. OAuth is the layer that prevents unauthorized use of MCP tools by traffic that has reached the server. Check as well whether your deployment needs OAuth sign-in set up through the tunnel, since that may be an additional step.